**Q: Which tools does the Fingerprint connector give Claude? Full list, please.**

The Fingerprint connector for Claude (the Fingerprint MCP Server, for Fingerprint's device intelligence platform) provides ten tools:

```
create_api_key
create_environment
get_api_key
get_current_time
get_event
list_api_keys
list_environments
search_events
update_api_key
update_environment
```

Going by their names, four concern API keys (`create_api_key`, `get_api_key`, `list_api_keys`, `update_api_key`) and three concern environments (`create_environment`, `list_environments`, `update_environment`). Two deal with events, `get_event` and `search_events`, and the remaining tool is `get_current_time`. The Claude marketplace listing describes the connector's overall job as querying identification events and managing a Fingerprint workspace to detect bots, account takeovers and suspicious activity.